**Decision guide: which part of Superpowers fits the situation?**

The Superpowers plugin for Claude Code supplies composable skills for test-driven development (TDD), systematic debugging, brainstorming, subagent-driven development with built-in code review, and writing new skills. Skills are invoked with slash commands. The situations below point to the part that applies.

**The requirements are still unclear and no code exists.** Invoke `/brainstorming`. It opens a Socratic brainstorming session that explores requirements and design, so that the requirements are refined before coding begins.

**A plan is ready to be carried out.** Use `/execute-plan`, which runs batched implementation plans and includes review checkpoints.

**Something is broken.** Turn to the systematic debugging methodology. Its four phases are root cause investigation, pattern analysis, hypothesis testing and implementation. Fixes have to wait, because the method demands an investigation of the root cause first.

**Repeated fixes are not working.** Count the attempts. Once three fix attempts have failed, a safeguard in the debugging methodology triggers a review at the architectural level.

**The goal is a new skill.** Go to the writing-skills module. It teaches users how to author a skill and how to test it, using TDD principles applied to documentation.